**The `/escalation_policies` endpoints of the PagerDuty REST API**

`POST /escalation_policies` creates a PagerDuty escalation policy, as documented in the pagerduty-api skill of Anthropic's claude-tag-plugins repository. The body is shown below in shorthand, and each target in it is either a schedule or a user.

```
{"escalation_policy":{"type":"escalation_policy","name","num_loops":2,"escalation_rules":[{"escalation_delay_in_minutes":10,"targets":[{"id","type":"schedule_reference"|"user_reference"}]}]}}
```

`GET /escalation_policies` lists policies and accepts `query`, `user_ids[]`, `team_ids[]`, `sort_by` and `include[]`, whose values are `services`, `teams` and `targets`. One policy is read, updated or deleted through `GET/PUT/DELETE /escalation_policies/{id}`.